A student is watching a background helper work on his coursework project in Claude Code. Thinking he can wipe the helper's history, he types `/clear` and gets a confirmation prompt. Then he tries `/model`, hoping to switch the helper's model, and it doesn't run.

Both reactions are safeguards that apply when a fork's or subagent's transcript is open. A fork is a subagent that inherits the conversation so far.

`/compact`, `/clear`, and `/rewind` act on the main conversation, so Claude Code asks for confirmation before running one of them from this view. Had the student confirmed, `/clear` would have acted on his main conversation instead of the helper, so he should decline.

`/model` and `/fast` set the main conversation's model and fast mode, so they don't run from this view. Plain follow-up messages and skills do go to the agent he is viewing.